Output tokens are a metric to track whenever thinking off is tested on the Claude API. With thinking turned off, some Claude models move their reasoning into the visible reply, so the reply grows even though the thinking tokens are gone. A comparison of thinking on against thinking off should therefore record output tokens next to latency, which shows whether the reasoning was removed or only relocated into the text that the user reads.